# Worked example: post-close commentary as a Claude scheduled task

A finance analyst has saved a Claude skill (a reusable written procedure) called `variance-commentary` and wants a draft waiting after each close. Scheduled tasks in Claude suit recurring work of this kind, including flash reports.

**First, a check.** A scheduled task runs with nobody watching, and Claude's safety guidance says not to schedule tasks that access sensitive files. This analyst's team doesn't treat the budget-vs-actuals export as sensitive, so scheduling is an option. On a team that did, the analyst would type `/variance-commentary` by hand after close.

**The request.** The analyst describes the task and asks for weekdays at 8:00 AM:

```
If a budget-vs-actuals export was added to the Close folder in SharePoint since 8:00 AM on the previous weekday, run /variance-commentary for cost center 410 and the month it covers, using that export. Make the draft a doc, in the order of commentary-template.docx. Do not send or post anything.
```

The folder and file names here are examples. Replace them with ones that Claude can open through your connectors, which give Claude access to tools such as Microsoft 365.

**Scheduling it.** Claude proposes a schedule, and the analyst reads it over and clicks **Schedule**. Had no proposal appeared, the route would have been **Scheduled**, then **New task**, then **Create with Claude**. Scheduled tasks have their own approval mode, and a new one may be set to act without asking, so the analyst opens the task and checks its mode.

**During and after a run.** When a connector tool needs the analyst's approval mid-run, the run may pause for an answer or complete without that tool. Each draft gets compared with its export before anyone else receives it.